An administrator at a county health office has run into behavior in the agency's Claude deployment that she can't explain or fix. So far she has been collecting staff complaints in a spreadsheet, unsure who at Anthropic should hear about them.

Claude for Government gives administrators two ways to report a problem. She can contact the agency's Anthropic representative, or she can use the **Support** link in the footer of the admin portal. The admin portal opens in a browser, at the agency's Claude for Government address followed by `/gateway`; it is not inside the Claude Desktop app. She signs in there, scrolls to the footer, and selects **Support**. To see whether the service itself is having trouble, she can also check status.claude.com under Claude for Government.